**So if the system prompt of a Managed Agents session is locked, how do I tell the agent about a new project convention? Do I have to start over?**

You can keep the session. Claude Managed Agents accepts a `system.message` event, which you send between turns to append system-level context to an existing session. Your new convention can go in that event.

Appending is all that the event does. The session's configured `system` field, set on the agent or overridden at creation, stays fixed for the session's lifetime, and `system.message` does not rewrite or remove it. If you need a different system prompt altogether, create a new session with the `agent_with_overrides` form of the `agent` parameter and pass `system` there.